No rechallenge information is needed to assign this causality grade to an adverse event. What it does need is evidence pointing to the study intervention with other influences unlikely: onset within a reasonable time after administration, little likelihood that concurrent disease or other drugs or chemicals are responsible, and a clinically reasonable response when the intervention is withdrawn (dechallenge). An event meeting these conditions is rated "Probably Related" on the five-category example scale in the NIH/FDA protocol template of Anthropic's clinical-trial-protocol skill (anthropics/healthcare repository).